A product engineer at a travel startup is defining a Claude Managed Agents agent on Amazon Bedrock and wants to know how to choose both the model and the place where it runs. One value settles both.

In the Anthropic Terraform provider, the `model` argument of the `anthropic_beta_bedrock_agent` resource takes an Amazon Bedrock inference profile ID, which is a model identifier that begins with a geography prefix. She sets it as `id` inside an object:

```terraform
model = { id = "us.anthropic.claude-sonnet-5-5" }
```

The prefix of the ID, such as `us.`, `eu.` or `global.`, decides where the model runs. In this example the prefix is `us.`, so she should read that first part of the ID as her choice of geography. The `model` argument is required.